Retrieving Zoom cloud recordings can go through three endpoints with three different granular OAuth scopes, as set out in the Zoom plugin's granular scopes reference in Anthropic's knowledge-work-plugins repository. For an account's recordings, only suffixed scopes are given: `cloud_recording:read:list_account_recordings:master` and `cloud_recording:read:list_account_recordings:admin`, for the endpoint "List an account's recordings". The other two offer a base scope plus `:admin` and `:master` forms. `cloud_recording:read:list_user_recordings` belongs to "List all recordings", and `cloud_recording:read:list_recording_files` belongs to "Get meeting recordings".